**Reference card: user profiles and enrollment links for end-customer ZDR**

Use this card when automating the per-customer work for vendors whose end customers apply to Anthropic for zero data retention (ZDR). Separating traffic and accepting the Platform Zero Data Retention terms are done once. Creating a profile and sending a link repeat for each end customer, followed by an approval check and a traffic move.

**Organization that makes the calls.** It is on the Claude API, is set to **Customer use** in the Verification Portal, and has no HIPAA readiness. Usually it is the same organization that serves end customers. The account team helps a vendor that has none.

**Access type.** Each end customer gets a user profile whose access type is `application`, which is the default value.

| Interface | Name |
|---|---|
| API field | `access_type` |
| Java, PHP | `accessType` |
| C#, Go | `AccessType` |
| CLI | `--access-type` |

**Attribution.** Every request made for that end customer carries the user profile's ID.

**Enrollment link.** The link is created for a specific user profile. What happens next depends on the recipient:

- An admin of the customer's Anthropic organization can apply, and no one else can.
- A customer with no organization creates one from the link.
- A customer that Anthropic approved earlier links the profile without reapplying.

**A `404` on link creation.** With a correct profile ID, confirm two things: the terms were accepted, and the organization is set to **Customer use**. Allow a few minutes for access to take effect, and take a persisting error to the account team.